**How do I pull a session's workspace files off Kubernetes during a restore of self-hosted Claude Managed Agents?**

Find the session's sandbox first. This lists each sandbox with its session and creation time. Put the environment's namespace after `-n`, and on Google Kubernetes Engine (GKE) write `sandboxes` in place of `sandboxclaims`:

```bash
kubectl -n cma get sandboxclaims -o 'custom-columns=NAME:.metadata.name,SESSION:.metadata.labels.anthropic\.com/session-id,SANDBOX:.status.sandbox.name,CREATED:.metadata.creationTimestamp'
```

Set `$SANDBOX` to the value in the `SANDBOX` column, or the `NAME` column on GKE. Then archive `/workspace` from the `worker` container:

```bash
SANDBOX=<sandbox-name>
kubectl -n cma exec "$SANDBOX" -c worker -- tar -C /workspace -cf - . > "$SANDBOX.tar"
```

Repeat the copy for each session that you want to keep. In a database restore, the sessions at risk are the ones created since the backup.